**Q: I'm new to scraping and a little nervous about a tool guessing what data I want. With Zyte Web Data in Claude Code, do I get a say, and does anything check the result?**

You get a say, and the result is checked. The Zyte Web Data plugin builds typed extraction schemas through an interactive approval loop. An extraction schema lists the fields to collect, with a type for each, and the approval loop is where you review it. The plugin also generates page objects, which its marketplace listing calls maintainable, and navigation spiders. Page objects hold the extraction code, and navigation spiders move through the site. According to the listing, the plugin validates everything with automated test crawls.